# Team note: assigning modules from "Claude on Google Cloud"

Our team is dividing up study of the Claude Academy course "Claude on Google Cloud", which deals with Claude on Google Cloud's Vertex AI. This note records three assignments and the reason for each.

**The engineer who writes our prompts takes "Prompt engineering techniques".** After an opening lesson called "Prompt engineering", the module has four lessons on technique: "Being clear and direct", "Being specific", "Structure with XML tags" and "Providing examples".

**The engineer who handles integrations takes "Model Context Protocol".** Model Context Protocol, or MCP, is an open standard. The module covers tools, resources and prompts in MCP. For tools there is a lesson on defining tools with MCP, for resources there are lessons on defining and on accessing them, and for prompts there are lessons on defining prompts and on prompts in the client. MCP clients, implementing a client and the server inspector are part of the module as well. The word "prompts" in these lesson titles should not be confused with the separate prompt engineering module, which is where clarity, specificity, XML tags and examples are taught.

**The engineer who owns the architecture takes "Agents and workflows".** On the workflow side, the module has one lesson each for parallelization workflows, chaining workflows and routing workflows. The lessons that follow are "Agents and tools" and "Environment inspection". Its last lesson before the module quiz, "Workflows vs agents", compares the two, which is the choice this engineer has to make for our project.